Two subsidiaries share one product-catalog extractor that asks the model for schema-shaped JSON. After both switch to Claude Fable 5.2, the first sees every call rejected with `400 invalid_request_error`. The second finds the JSON feature unavailable.

Organization settings explain both symptoms. Claude Fable 5.2 (`claude-fable-5-2`) is a Covered Model, which requires 30-day data retention. An organization configured for zero data retention (ZDR) gets `400 invalid_request_error`, so rewriting the prompt will not help the first subsidiary. It has to call the model from an organization with 30-day retention.

The second subsidiary is a CMEK organization, one that uses customer-managed encryption keys. Structured outputs, the feature the extractor depends on, are not available on Claude Fable 5.2 in a CMEK organization. There the extractor must either work without structured outputs or stay off Claude Fable 5.2.